**What the MCP Registry stores**

The MCP Registry, currently in preview, hosts only metadata about Model Context Protocol (MCP) servers. It does not host artifacts, meaning the server's actual package files. For a package-based MCP server this fixes the order of work: the package is published first, for example to npm, and the server is published to the MCP Registry afterward.